Dmitri is writing a thin HTTP client for his company's platform team, and he wants each method signature to mark which request headers callers may set. He has reached the method that retires a saved, self-running agent setup and needs its header list.

That method wraps Archive Deployment, `POST /v1/deployments/{deployment_id}/archive`, part of the Claude API's Managed Agents beta. A deployment is a configured instance of an agent. The endpoint defines three headers, and all three are optional:

- `anthropic-version`, a string.
- `anthropic-beta`, an array of `AnthropicBeta` values.
- `anthropic-workspace-id`, a string.

Dmitri should model `anthropic-beta` as a list and the other two as single strings. In the example requests, `anthropic-version` is `2026-10-21` and `anthropic-beta` is `managed-agents-2026-04-01`. The `anthropic-workspace-id` header shows up in the example for Claude Platform on AWS. Authentication is sent in addition to these three headers.